Improving a Claude-powered app round by round, with a fixed eval as the yardstick, is a structured job: prerequisites come first, then an agreed plan, then repeated runs and edits until progress stalls or the budget is spent. The goal may be a higher quality score, or lower cost or latency at the same quality. This iterative process is called hill-climbing on an eval, and a developer enters it with `/claude-api hillclimb`.